**Claude Mythos 5.1**

Claude Mythos 5.1 is a Claude model that Anthropic launched on September 1, 2026 for participants in Project Glasswing. Its model ID is `claude-mythos-5-1`. The model comes with a retention condition: it requires 30-day data retention, and it can't be used under zero data retention without express authorization from Anthropic.